**Claude Code v2.1.318 and the missing-folder error**

`Session failed: working folder not found:` is the error a `claude remote-control` server prints when a session's folder doesn't exist. This server is how Claude Code's Remote Control serves local sessions to a phone or browser. Before v2.1.318, the same failure was reported as `Session failed: spawn error:` together with an `ENOENT` message, and that message named a program file rather than the folder that was missing.